**Which Polywhaler tool names deal with trades and wallets? I want to recognize the calls Claude makes.**

The Polywhaler plugin for Claude, which researches large trades on Polymarket and Kalshi, lists these tools for that work:

- Trades: `get_trade`, `list_trades`, `list_wallet_trades`
- Wallets: `get_wallet`, `get_wallet_positions`, `get_wallet_score_history`
- Clusters: `get_wallet_clusters`, `list_clusters`
- Aggregated positions: `list_aggregated_positions`
- Watchlist: `add_to_watchlist`

In Polywhaler's terms, clusters are groups of wallets that appear to be one trader, and the watchlist holds the wallets you follow. Apart from the watchlist, every tool is read only, and Claude follows or unfollows wallets only if you allow it when connecting. Each call counts as one request against the account's daily API quota.